**`/resume` in Claude Code**

`/resume` is a command you type inside an active Claude Code session. It switches you to a different session, meaning another saved conversation. This sets it apart from `claude --resume` and `claude --continue`, which are run from the shell to open a session in the Claude Code CLI.

```text
/resume
```